**Q: What does the NCR skill lose when it can't reach NetSuite or Infor M3?**

It loses shipment data. The `ncr-writeup` skill in Claude for Manufacturing locates suspect parts for a nonconformance report (NCR), and it reads shipments from the ERP, either Oracle NetSuite or Infor M3, because the workbook never carries them. With the ERP unavailable, on-hand inventory can still come from the workbook. Quantities in transit and quantities at a customer cannot. For those two locations the skill asks about shipments and records them as unverified until someone confirms the answers.